Grace has just joined a logistics company as a backend engineer. She assumes that the coding agent needs a separate purchase, and the assumption seems confirmed when her first sign-in ends with 403 Forbidden.

No separate purchase is needed. Claude Code is included with paid Claude plans and with Console (API) access. Grace signs in with her work account, and SSO (single sign-on) is handled automatically.

A 403 Forbidden after logging in to Claude Code usually means that the admin has not yet enabled Claude Code for the workspace. Her first move is to ask the admin to turn it on. If it turns out to be enabled already, the other known cause of a 403 is a corporate proxy interfering.